The Analytics API for Claude Enterprise pulls usage and cost data programmatically into an organization's own finance tooling. It carries the same usage and cost data as the other spend surfaces, the analytics dashboard and Analytics chat. Its intended uses are reconciliation and chargeback. A Primary Owner generates the key for it.